# Case study: the key that outlived its creator

A company on Claude Enterprise manages its IP allowlist, the set of address ranges allowed to send requests, through the Claude Admin API (beta header `admin-ip-allowlist-2026-10-22`). Its primary owner created an Enterprise Admin API key with `write:ip_allowlist` and later left. Three tools shared the key: a network sync job and two dashboards.

**Finding 1: the key was still live.** An Enterprise Admin API key with `write:ip_allowlist` goes on working after its creator leaves or changes role. Any holder could have widened the list to admit every IPv4 address, or blocked every system that the allowlist covers except their own. In a Claude Console organization, that blocking power reaches production API traffic.

**Finding 2: switching the allowlist off would not have made the key harmless.** While the allowlist is off, a stolen credential can rewrite the list from any address, and the rewritten list takes effect when someone turns it on. The team added a review of the list before any switch-on.

**Changes made.** The dashboards received keys with `read:ip_allowlist`. The sync job received a new write key, held in a secrets manager, and the old key was deleted. A Claude Console organization would have had another option: a short-lived WIF token, for jobs whose platform has an identity provider.

**Errors during the rotation**

- A replacement key created for the parent organization, and not in the organization that owns the list, returned 401. Missing, invalid and workspace-scoped credentials return 401 as well.
- A dashboard key sent to the write endpoint returned 403 because it lacked the scope. A linked account whose role can't manage the allowlist gets the same status.
- A hand-written request without the beta header returned 404.